**`n_per_arm`, `n_total` and `adjusted_n_total`**

`n_per_arm`, `n_total` and `adjusted_n_total` are the three results that the clinical-trial-protocol skill (Anthropic's life-sciences repository) tells Claude to report after its sample size calculator runs successfully. They are the sample size per arm, the unadjusted total and the total adjusted for dropout. The last of these serves as the final enrollment target. Claude is also told to display a notice to the user before starting the calculator. The results are incorporated into Section 9.2 (Sample Size Determination) of the protocol.